**Question from a Google Cloud admin:** I was going to run a cron job that mints Google access tokens and pushes them into a Claude Tag `bearer` credential. Is there a less fiddly way?

**Answer:** Yes: use the `gcp_service_account_key` credential type and skip the cron job. You give it the service account's JSON key and OAuth scopes, and Claude Tag obtains the access token from Google and attaches it to Claude's request. In `allowed_hosts`, name the hosts of the Google APIs that Claude calls, such as `storage.googleapis.com` for Cloud Storage. Google's token host doesn't have to be on that list. You create the credential in a Bundle through the Claude Tag API, which is a beta available to Claude Enterprise organizations only.